The text placed in `deny_reason` goes in front of the end user. When an Inference hooks AI security server, the HTTPS service that judges requests for a Claude Enterprise organization, blocks a request, this is the message the person reads. It is truncated at 500 characters, so anything past that point never reaches them. A 700-character explanation, for example, loses its last 200 characters, which is a reason to put the most useful sentence at the start.